To judge fit or positioning before a sales call, Claude needs to know what the seller's own company offers and which buyers it targets, the ICP. A plain lookup needs none of this, so it is not loaded then. When a step does call for it, the order is `Me.company` (name, domains, summary), next an Organization lookup if that comes back empty, next a web search, and finally a question to the user, asked no more than once in a session. The call-prep skill of the Common Room plugin names this information "company context".